An engineer at a real-estate listings portal built an alert that scans for log entries stamped within the last few minutes. One week a record about a changed security statement turned up in storage, but nobody was notified: its timestamp was already hours old on arrival.

The record was a Security posture activity (`org_security_control_attestation_updated`) from Anthropic's Compliance API Activity Feed. Such an activity can become queryable later than the usual 1-minute indexing lag, with a `created_at` in the past. The 4-hour re-read or the daily 15-day re-read picks it up, yet a rule watching only recent `created_at` values overlooks it.

Alerts in the SIEM (security information and event management system) can instead use the time at which the integration stored the activity. Record that time when storing each new `id`, and key the rule to it. Anthropic's guide "Detect changes in Security posture" covers this approach.